**I'm new to LLMs. My manager wants Claude to "route" our support tickets. What is Claude actually doing in that setup?**

It is classifying. Ticket routing with the Claude API is a type of classification task: you send the content of a support ticket, and Claude analyzes it and places it in one of the categories you defined in advance. Those categories can be based on the type of issue, the urgency, the expertise required, or other factors relevant to your team.

For instance, you might define `Support, Feedback, Complaint`, `Order Tracking`, and `Refund/Exchange` as labels. Your own code then extracts the label from Claude's response and uses it to decide who gets the ticket.